**`202 Accepted` in MCP Streamable HTTP**

`202 Accepted` is the HTTP status that a Model Context Protocol (MCP) server MUST return, with no body, when it accepts a JSON-RPC notification POSTed over Streamable HTTP (revision 2026-07-28). If the server cannot accept the notification, it MUST return an HTTP error status code instead, for example `400 Bad Request`. The body of that error MAY be a JSON-RPC error response with no `id`.